August 14, 2026 was the date Anthropic set for new Claude Code sessions on Pro, Max, and Team plans to begin running without per-action permission prompts by default. Two groups were handled differently under the plan Anthropic published on August 7, 2026: a user with a pinned default kept it untouched, while a user who had chosen some other default might be asked once whether to switch. The setting that became the default is auto mode, in which a classifier reviews each tool call.